**Completeness, Staleness and Duplication checks**

Completeness, Staleness and Duplication belong to the data-sanity gate that the portfolio-rebalance-review skill of Anthropic's Claude for Financial Advisors plugin runs before drift analysis. Completeness flags a position lacking cost basis, quantity or an asset-class/sleeve tag instead of quietly leaving it out of drift or tax calculations. Staleness flags a mark with an as-of date materially older than the rest of the portfolio, a common case for private or illiquid holdings. Duplication flags exposure that may appear more than once, for instance a fund-level position pulled together with its lookthrough decomposition into underlying constituents, or a held-away account already visible through the primary connector.